Android-MCP, an open-source MCP server in the Claude marketplace, lets LLM (large language model) agents carry out real-world tasks on Android devices. Its listing names three examples: app navigation, UI interaction and automated QA (quality assurance) testing. According to the same listing, the agents do this work without relying on traditional computer-vision pipelines or on preprogrammed scripts.